The token from a biotech lab's instrument-booking service had grown to about 9,000 bytes. When the lab's developer tried to store it as a header value in a Claude Tag Bundle, the request failed with `400` and no error code.

A `bearer` credential in the Claude Tag API (beta, Claude Enterprise organizations only) keeps its secret in `headers`, and three limits apply:

| Field | Limit |
| --- | --- |
| `headers` | 1–16 entries |
| A header's `name` | 128 bytes |
| A header's `value` | 8,192 bytes |

A request outside any of them returns that same `400` without a code. Here the value was over 8,192 bytes, so the developer needs a shorter token from the booking service. On a later update, sending `auth` for a `bearer` credential replaces the whole object, so it must list every header and its value.